# Worked example: reordering shipping labels with Claude Duet and Shop Pay

Dana is on a Pro plan in the US and uses Claude Duet, a research preview for Pro and Max plans in the US. She hasn't yet connected Shop Pay, Shopify's wallet.

**The request.** Dana writes, "Order more shipping labels, same as last time." This task needs a payment, so Claude Duet suggests connecting Shop Pay, and she does.

**The approval.** Claude Duet finds the labels and asks Dana to approve the purchase. She clicks "Review in Shop Pay" and then approves it.

**The payment.** Claude Duet pays through Shop Pay with a one-time card. The card is scoped to the amount Dana approved, and it works for this order of labels alone. A second order next month would use a one-time card of its own.

**If the site had blocked the payment.** Not every checkout ends this way. Some sites can block Claude Duet from paying, and on such a site Dana might have needed to complete the purchase herself.

**After the order.** Suppose the labels arrive in the wrong size and Dana wants to send them back. Although Claude Duet placed the order, refunds, returns and order problems are handled by the store that sold the labels, so she contacts that store directly.